Developers who want Buildkite's official skills for an AI coding agent, whether that agent is Claude Code, Cursor, or another one, can find them packaged as a plugin on the Claude plugin marketplace. The plugin carries the plain name Buildkite, and its marketplace page is at claude.com/marketplace/plugins/buildkite, where the skills are described as official.